The `version` value `"latest"` is the recommended setting for Anthropic-managed Skills on the Claude API (beta), the pre-built packages such as `xlsx` that Anthropic updates automatically. The Claude Cookbook tutorial of October 14, 2025 adds a caveat: pin specific versions for production stability. Custom Skills, which users define for their own workflows, use epoch timestamps as their versions. In the Anthropic Python SDK, the value is set in the `container` argument of `client.beta.messages.create()`:

```python
container={"skills": [{"type": "anthropic", "skill_id": "xlsx", "version": "latest"}]}
```